`thinking` blocks matter to Claude Opus 5.6 code on both the response side and the request side of the Messages API. They can come first in a response, so the answer should be located by block type, as in this Python loop:

```python
for block in response.content:
    if block.type == "text":
        print(block.text)
```

On the request side, sending thinking blocks back to `claude-opus-5-6` comes with a condition: earlier turns must stay unchanged. A request that breaks the condition can return a 400 error.